An ID beginning with `env_` identifies a Claude Managed Agents environment, and it is the value that a session takes as `environment_id`. To obtain one for a cloud environment with limited networking that allows package managers and MCP servers, Python code calls the beta method `client.beta.environments.create` and reads `id` from the result.

```python
import anthropic

client = anthropic.Anthropic()
env = client.beta.environments.create(
    name="my-dev-env",
    config={
        "type": "cloud",
        "networking": {
            "type": "limited",
            "allow_package_managers": True,
            "allow_mcp_servers": True,
        },
    },
)
environment_id = env.id  # prefixed env_
```